Noor is preparing a workshop on debugging MCP servers and wants to trigger, on demand, both a wrong-tool-name failure and a bad-arguments failure in front of the class.

Both are easy to produce in the MCP Inspector, which shows a `tools/call` rejected with `-32602` as one of two error panels on either protocol era.

For "Unknown Tool", she calls any name absent from the server's `tools/list`. For "Invalid Parameters", she calls `trigger_invalid_params`, a tool in one of the Inspector repository's test configs. Once the repository is cloned and its test servers are built, she starts that server from the repo root:

```bash
node test-servers/build/server-composable.js --config test-servers/configs/xmcpheader-modern-http.json
```

The server prints its URL on stderr. Both failures carry `-32602`, so she can point out that the Inspector reads the message to choose the panel.